**The `com.anthropic.aibo.macOS` preference domain**

`com.anthropic.aibo.macOS` is the preference domain for managing Claude Duet for Mac with a configuration profile. The app's computer use (beta) and folders features already follow the computer use, folder, and organization limits in Claude Desktop's profile. For other settings, an admin deploys a second profile for this domain, with the same key names. Usable keys include `forceLoginOrgUUID`, `disableMultiAccount`, `disableAutoUpdates`, and `computerUseEnabled`. A value counts only when the profile enforces it. The app serves organizations on Team plans, and on Enterprise plans in the private beta.